**Spawn reason values: full list?**

*What can `CLAUDE_RUNNER_SPAWN_REASON` be, and does it accumulate everything that happened to a session?*

For the `spawn-runner` hook in a Claude Code self-hosted environment (public beta, Team and Enterprise plans), the variable tells the hook why a runner was requested. There are nine values: `session_created`, `no_runner_registered`, `hook_failed`, `runner_lost`, `runner_reported_failure`, `resumed`, `requeued`, `server_retry` and `prewarm`.

It doesn't accumulate. Each value gives only the last cause that Anthropic recorded for the session, not its history. To see the reasons for earlier requests, search every orchestrator replica's log for `session=` and the session's `CLAUDE_RUNNER_SESSION_UUID`.

The orchestrator needs Claude Code v2.1.318 or later. The variable can be unset and Anthropic can add values, so keep a default branch if your hook branches on it.